`default_inference_geo` is an optional field of the `data_residency` object in the Claude API's Update Workspace endpoint. It sets the inference geo that is applied when a request omits the geo parameter, and its values are `"global"` and `"us"`. The default must be a member of `allowed_inference_geos`, the workspace's permitted geos, unless that field is set to `"unrestricted"`.

```json
{
  "data_residency": {
    "allowed_inference_geos": ["global", "us"],
    "default_inference_geo": "global"
  }
}
```